The Dext connector for Claude includes Workflow features for accounting and bookkeeping firms. They track flows, the term the Dext listing uses for the items followed in a practice's workflow, by status, due date or assignee. The result is a view of which work is in progress, which is in review and which is at risk across the practice.